**Q: I was curious how the session-report skill makes its HTML page. My guess was that Claude writes the whole file from scratch each time. Is that how it works?**

No, the page starts from a template. Anthropic's session-report skill for Claude Code bundles `template.html` alongside its `SKILL.md`, and the skill has Claude copy it into the current working directory under a timestamped name:

```sh
cp <skill-dir>/template.html ./session-report-$(date +%Y%m%d-%H%M).html
```

`<skill-dir>` is the directory containing `SKILL.md`. Claude is then told to change the copied file with the Edit tool rather than the Write tool. The stated reason is to preserve the template's JS and CSS.